Four kinds of self-hosted Claude Managed Agents deployment always need a credentials encryption key. One is any Docker Compose install. Another is a server whose database was ever given a key. The remaining two are a server that sets `git.allowed_hostnames` and a server that stores OAuth credentials with no secret manager. For each of these, provide `CMA_STORE__CREDENTIALS_ENCRYPTION_KEY` in the environment. The option that otherwise permits starting with no key and storing plain-text credentials in PostgreSQL, `store.allow_unencrypted_credentials`, doesn't exempt them.